**The `read_only` access level and its two effects**

`read_only` is a value for the `access` setting of a memory store attached to a Claude Managed Agents session (beta). When the session runs in a self-hosted sandbox, your worker downloads the store into a directory under `/mnt/memory/`. With `access: "read_only"`, the agent's `write` and `edit` tools refuse to change any file in that directory, and the worker uploads nothing from it. The refusal covers those two tools only. A `bash` command can still alter the local files, although such alterations never reach the store.